An event planner attaches a venue brochure while asking Claude to tidy his proposal deck. A colleague tells him everything stays on the computer, since the chat list lives in the browser, and that emptying the list erases it all.

The colleague is mistaken on both points. When a user signs in to Claude for PowerPoint with a Claude account and connects directly to Anthropic, the add-in sends the conversations to Anthropic. That includes the content Claude reads from the presentation and any attached files, such as the brochure. The chat history in the browser is a local copy. Clearing it from Settings removes only that copy and does not delete the messages or attached files that Anthropic keeps. On the backend, inputs and outputs are deleted within 30 days of receipt or generation, apart from exceptions outlined in Anthropic's privacy article on organization data storage.